**Frontify plugin: workflow and comment tools**

The Frontify plugin in the Claude marketplace lets users route assets straight through review workflows. Its listed tools for workflows and comments include these five:

```
frontify_create_workflow_task
frontify_delete_workflow_task
frontify_add_workflow_checklist_item
frontify_create_asset_comment
frontify_get_asset_comments
```

Three of the names refer to workflows: creating a task, deleting a task and adding a checklist item. The other two refer to comments on assets, one for creating a comment and one for getting comments.